A user who wants Claude to help with LinkedIn ads can either supply Campaign Manager exports or let the work happen live through a bundled PaidSync connector. Approval from the user is requested before any change is made, according to the Claude marketplace listing. These two working modes and the approval step belong to the skills in LinkedIn Ads Skills by PaidSync.ai.